**Q: Does the frontend-design skill do anything about Claude repeating the same design ideas from one pass to the next?**

It offers a suggestion. Anthropic's frontend-design skill, found in the claude-plugins-official repository, observes that human creatives have memory and always try to do something new. From that it proposes that Claude quickly jot down notes about what it has already tried, because such notes can help in future passes.

The suggestion is conditional: it applies if Claude has a space to write the notes in. It is also phrased as something that "can help," which makes it softer than the skill's direct instructions. The notes are meant to be quick, and their subject is what has been tried so far.